**Q: I've shipped products for years and I'm handing more and more to AI. Does Claude Academy's builders course give any rule of thumb for what is safe to hand off and what I should keep?**

It does. Claude Academy's "AI Fluency for builders" course separates implementation from judgment: delegating implementation to AI is usually safe, and delegating judgment to AI is usually not.

Both halves say "usually", so read it as a general guide and not as an absolute rule. The deciding stays with you, and one goal of the first lesson is that you can determine if, when and where to delegate to AI in the builder process. Delegation is also one of the four competencies in the course's 4D Framework, along with Description, Discernment and Diligence.